**Q: I've built finance and HR models for years, and I don't want an assistant silently overwriting a broken formula with its best guess. Do I get a say?**

You do. When Claude for Excel fixes a formula error, it explains the root cause, shows you the options and lets you decide, so you stay in control of what changes.

Claude Academy's HR headcount planning tutorial has a concrete case. A #REF! error (a broken cell reference) sat in cell E15 on the Headcount tab. After tracing it to a deleted cell reference, Claude offered three choices for the fix: 0, 1 or a custom value. The user picked from those options. Claude for Excel runs as a sidebar that reads the whole workbook and is available on all paid plans.